When every member loses an MCP server in the Claude for Microsoft 365 add-in, one cause is a rule in that server's "Tool policy", which no group's permission policy can override. When only one group's members lose it, the rule may be in that group's permission policy; belonging to a second group that selects the server rule-free doesn't restore it. The rule's value makes no difference, so "allow" has the same effect. The add-in drops the whole server because it has no way to apply the Enterprise Admin Console's tool rules.